Marking up text in a PDF involves coordinates on the page, and they can either be given by hand as `rects` or found automatically. Automatic lookup is what `highlight_text` offers, so it is the advised choice over manual `rects` when the target is text. That advice to Claude appears among the tips of `/pdf-viewer:annotate`, the collaborative annotation command in Anthropic's PDF Viewer plugin.